**Structured outputs need a "finished" signal with async tools**

Structured outputs are supported alongside async tools in the Claude Messages API, with one caution. Claude can end its turn while a call is running, so the JSON it returns isn't always the final answer. Two safeguards are available. The schema can include a field that says whether the work has finished. Alternatively, the application can check its own running calls before it treats the response as final.